**Once a team's work is organized into projects and tasks, what do agents need in order to act on it?**

Anthropic's September 2026 article on Asana's human-agent teams points to three capabilities: persistent memory, their own credentials, and shared context. The three were described earlier, in "Building effective human agent teams," the first post of Anthropic's series on the topic. The Asana article puts them in a particular order relative to the work. First the structure gets put in place, which at Asana means projects and tasks. After that, agents with those three capabilities can act on it.